A small agency builds pitch decks for clients with Claude and passes the model cost along. Its app already shows a live counter while Claude reasons, so a developer reused that counter's final number on invoices. The figures don't match what the agency is charged.

The counter sums the `estimated_tokens` field, which the Claude API adds to streamed `thinking_delta` events when a request sends the `thinking-token-count-2026-05-13` beta header. Each value in this beta feature is approximate, and its purpose is to show how much Claude has thought so far.

Billed tokens are reported in the response's `usage`, so the invoicing code should read that instead. Measuring the visible summary would also be wrong, because output tokens count the full thinking and not the summary. The counter can stay on screen as a progress indicator.